**The `user_profile_id` path parameter of Create Action URL**

`user_profile_id` is the path parameter of the Create Action URL endpoint in the Claude API's beta user profiles API. It is a string, and it holds the ID of the user profile that the action is for. User profile IDs have the form `uprof_...`. The value fills the placeholder in the route:

```
POST /v1/user_profiles/{user_profile_id}/action_urls
```